**My developers run Code sessions inside WSL with Claude Desktop on 3P. Will the proxy I push through registry policy reach them there, and are there any gotchas?**

In Claude Desktop 20.24353.0 or later, the agent (the Claude Code engine) in a Code session in Windows Subsystem for Linux uses the pinned proxy key, `egressProxyUrl` or `egressProxyPacUrl`, if one is set. Two cases are excluded. The pinned key doesn't apply when the WSL distribution has a proxy setting of its own, and it doesn't apply when the pinned proxy is at a loopback address, such as a local forwarding proxy at `http://127.0.0.1:<port>`. If your proxy intercepts TLS, install its root certificate in the WSL distribution.